In a hurry, Aiko wired up a small tool for Claude with one input and left the explanatory text blank, assuming its purpose was obvious. Now she wonders what that blank costs.

The Claude Cookbook "Tool evaluation" recipe (September 2025) includes an example in the same state. Its `calculator` tool takes a single parameter, `expression`, and has no tool description in its schema. The recipe's Python code sets the model to `claude-sonnet-4-6` and asks each agent to comment on tool descriptions inside `<feedback>` tags. In the sample report, the agents flagged the gap again and again. One called the description "completely absent", which made it difficult to understand which types of expressions were supported. Another blamed the missing description for its initial errors with `sqrt()` and `^`.

Running her tool through the recipe would give Aiko the same kind of Feedback on her own schema.